**One action for the case list and the case detail**

*Going by the naming elsewhere on Claude Platform on AWS, I expected a List action and a Get action for compliance review cases. I can't find that pair. And how does someone reply to a case?*

There is no pair to find. A single AWS IAM action, `RevealAccountComplianceReviewCases`, authorizes both read routes, and answering is authorized separately:

```text
GET  /v1/compliance/review/cases               RevealAccountComplianceReviewCases
GET  /v1/compliance/review/cases/{id}          RevealAccountComplianceReviewCases
POST /v1/compliance/review/cases/{id}/respond  RespondToAccountComplianceReviewCase
```

A principal that holds only the first action can browse cases and open one, but it cannot submit a response until you also grant `aws-external-anthropic:RespondToAccountComplianceReviewCase`. CloudTrail classifies both actions as Management events.